**Conditions that set `email_verified` to `true`**

`email_verified` is `true` in a sign-in's ID token when the app requested the `email` scope and the person reached Claude in one of three ways. With Google, Google must report the address as verified. With the organization's single sign-on (SSO), the address must be on one of that organization's verified domains. With an emailed sign-in link or code, Anthropic sent it to the address and the person used it. Signing in with Claude is a Beta Service.